Events for an MCP Task in Claude Managed Agents (beta) match those of any other MCP tool call. An MCP Task is a call that an MCP server runs beyond the usual time limit in a session with async tools. Its `agent.mcp_tool_result` event comes when the call ends. Between start and end, the agent can't see the task's progress, even if the MCP server reports it.